**Comparison: two Code with Claude sessions at 13:15**

Anthropic's Code with Claude schedule put two sessions in the 13:15 to 13:45 slot, on different stages.

| | "Same model, three different worlds: Japan, India, Australia" | "The last mile is the spec" |
|---|---|---|
| Stage | Builder stage | Founder stage |
| Time | 13:15 to 13:45 | 13:15 to 13:45 |
| Language | Bilingual, Japanese and English | Presented in Japanese |
| Organizations listed | Anthropic, Spruik Co., HaemoLink, Determinant, Inc. | Tsukumo Labs Inc. |

Language is one clear difference between them. The Founder stage session, with Hitoshi Tsuyuki and Sumiki Hori of Tsukumo Labs Inc., was marked as presented in Japanese. The Builder stage session was billed as a conversation in both Japanese and English, to be moderated by Anthropic's Head of Community.

The mix of organizations also differs. Both speakers for "The last mile is the spec" came from one company, whereas "Same model, three different worlds: Japan, India, Australia" drew its listed participants from four. Rye Smith appeared for Spruik Co., Yuta Hayashi for Determinant, Inc., Sumeet Doshi for HaemoLink and Jason Bigman for Anthropic.

The Builder stage session was built around a regional contrast. In Anthropic's words, "Claude is identical in Tokyo, Mumbai, and Melbourne, but what gets built with it looks completely different." The three cities in that sentence match the three countries in the title: Japan, India and Australia.